`flagger` is the Write-holder in the Statement Auditor managed-agent template, which audits LP (limited partner) statements and lives in Anthropic's anthropics/financial-services repository. Of the template's three isolation tiers, it is the one given write tools: it has `Read`, `Write` and `Edit`. It has no connectors and does not touch untrusted documents. Its output is the sign-off file `./out/signoff-<batch>.xlsx`.